One customer's script keeps hammering the public API that Adaeze maintains, and she needs to throttle requests. The job will reach into several files, and she wants to agree on the approach before any code moves.

Claude Code's plan mode fits this, and the workflow runs in three stages. First, Adaeze presses Shift+Tab twice to cycle into plan mode (the first press enters acceptEdits) and asks for a plan with no changes:

```text
Plan how you'd add rate limiting to the public API. Don't change anything yet.
```

Second, she reviews the plan and adjusts it in conversation until it matches her intent. Third, she switches modes and says "do step 1." Working in this order catches misunderstandings while they are still part of a plan, before they become a large diff across many files.